The failure counter for a greenhouse-monitoring service has a bucket labelled "other", and it filled up on the night a bad DNS setting reached the servers. The Go code sorts failures only by looking for `*anthropic.Error`, which never matched.

That result is expected. In the Anthropic Go SDK, `*anthropic.Error` is for errors that come from the Claude API, and a request that never connected got no API response. When the SDK can't connect, use `errors.As` to find a `*url.Error`, which might wrap a `*net.OpError`:

```go
var apierr *anthropic.Error
var urlErr *url.Error
switch {
case errors.As(err, &apierr):
	count("api_status")
case errors.As(err, &urlErr):
	count("connection")
default:
	count("other")
}
```

Here `err` is the non-nil error from `client.Messages.New()` and `count` is the service's own metrics helper. The `*net.OpError` isn't guaranteed to be present, so the code matches on `*url.Error`.